**My manager thinks an MCP gateway is a one-agent expense, but also that it'll make the agent smarter. Is either true?**

Neither holds up, according to Anthropic's article "Don't let infrastructure slow down your agent build". An MCP gateway is a single authenticated endpoint in front of a company's MCP servers, and the same one can serve every AI tool in the company, such as Claude.ai, so the work benefits far more than one agent. Because every tool call passes through it, you can record each call and its response there and add them to logs and transcripts. On quality, the article says that the gateway routes calls, while the tools behind it decide how well the agent works.